The AI Producer by OpusClip connector, which appears in the Claude marketplace as a way to edit videos with AI, lists three tools that deal with motion assets. They are `list_motion_assets`, `get_motion_asset` and `materialize_motion_asset`. Its listing also names motion graphics among the things a user can direct in chat.